**Q: My custom Claude skill has scripts that rely on pandas. Where do I declare that, and does every skill need such a line?**

Use the `dependencies` field in the metadata of skill.md, the core file of the skill. It lists the software packages your skill requires, for example:

```yaml
dependencies: python>=3.8, pandas>=1.5.0
```

Not every skill needs it. The `dependencies` field is optional metadata, so a skill made of plain instructions can leave it out. The two fields you must include in the YAML frontmatter at the start of skill.md are `name` (64 characters maximum) and `description` (1,024 characters maximum). Skills also require code execution to be enabled.